**Q: My MCP client reads resources from a server. I figured I could treat everything that comes back as plain text. Any catch?**

There is one. A Model Context Protocol (MCP) client that reads resources, the primitive for read-only data exposed by an MCP server, needs proper MIME type handling. A MIME type is a label identifying the format of content. Resource content can be JSON or text, and the client's resource-reading code should handle each according to its MIME type instead of assuming everything is plain text. Claude Academy's course "Introduction to Model Context Protocol" covers implementing resource reading in clients with MIME type handling for JSON and text content.